A project's `.claude/settings.json` or `.claude/settings.local.json` can declare a `headersHelper` on a marketplace `url` source, a command that prints the HTTP headers for that plugin marketplace's requests. Claude Code runs a command declared there only after the user accepts the workspace trust dialog for that folder itself. Trust granted to a parent folder doesn't count as acceptance, and a `-p` or SDK session doesn't count either.